Advance notice that a Claude Code organization sign-in is running out appears in two places and starts 7 days before the end date. A `claude -p` run with text output writes a stderr line starting `Warning: your organization sign-in expires`, and an interactive terminal session puts text like `Your organization sign-in expires in 3 days` on its start screen. Developers working in the VS Code chat tab get no such notice there. These warnings, for Enterprise Admin Console organizations, require Claude Code 2.1.347 or a later version.